**Q: I'm fairly new to the Messages API. Is the model's answer always the first item in `content`?**

You can't count on that with Claude Fable 5.2. A response's `content` is a list of blocks, each with a `type`, and `thinking` blocks come first. An expression like `content[0].text` can therefore land on a thinking block rather than on the answer. Code written for Claude Opus 5 with thinking disabled is where this shows up, because Claude Fable 5.2 doesn't let you turn thinking off. Select by type instead, as in this Python snippet:

```python
# By position: unreliable on claude-fable-5-2
answer = response.content[0].text

# By type
answer = "".join(b.text for b in response.content if b.type == "text")
```